**Q: Where do I generate an API key for creating user profiles on Claude Models on Google Cloud (Anthropic managed)?**

You don't use one. On Claude Models on Google Cloud (Anthropic managed), the calls that create user profiles authenticate with Google Cloud credentials, and the profiles are stored in your organization on that platform.

There are two ways to make the calls: the latest version of the SDK client for Claude Models on Google Cloud (Anthropic managed), or requests to the organization-level base URL. Once a profile exists, attribute an end customer's requests by passing its ID in the SDK's user profile argument, which sets the `anthropic-user-profile-id` header for you.